**Seeing which domains a Claude Tag bundle has**

To find out what domains exist on a given Claude Tag bundle, send GET to /v1/organizations/claude_tag/bundles/{bundle_id}/domains. The Anthropic TypeScript SDK types the result of that request as `BetaClaudeTagBundleDomainsPageCursor`. The call that makes it takes the bundle's ID rather than any domain's ID, and it is the beta `list` method on `bundles.domains`:

```ts
client.beta.organization.claudeTag.bundles.domains.list(bundleID, { ...params })
```